During review of a translation service for game dialogue, a colleague notices that the new Rust code sets a preview-only option but never announces the opt-in to the API. The author assumed the library handled that.

It does not. In the Claude API's Rust SDK (the beta `anthropic` crate), a beta feature has two parts: the field on the params and a beta header that names the feature. Setting the field leaves the header off, so the developer calls `add_beta()` with the beta's name. For server-side refusal fallbacks, the pair looks like this:

```rust
use anthropic::types::beta::messages::{BetaFallbacksParam, BetaMessageParam, MessageCreateParams};

let params = MessageCreateParams::new(
    "claude-opus-5-6",
    [BetaMessageParam::user("Translate this line into German")],
    16000,
)
.add_beta("server-side-fallback-2026-07-01") // the header
.fallbacks(BetaFallbacksParam::Default); // the field
let message = client.beta().messages().create(params).await?;
```

The request goes through `client.beta().messages()`, with `MessageCreateParams` imported from the beta module.